# Enterprise-managed authorization in the MCP Inspector

The MCP Inspector supports a mode called enterprise-managed authorization, switched on for an individual server with `oauth.enterpriseManaged`. Two parties take part besides the Inspector: the enterprise identity provider (IdP), configured in Client Settings, and the resource authorization server, which issues the token for the MCP server.

The flow has three stages. First, the Inspector signs you in at the enterprise IdP. Second, it exchanges that sign-in for an ID-JAG, an intermediate grant whose audience is the issuer that the resource authorization server advertises. Third, it redeems the ID-JAG at the resource authorization server.

How the Inspector authenticates as a client in the third stage depends on what is configured:

1. With a **Resource AS Client Private Key** (`oauth.clientPrivateKey`), the redemption uses `private_key_jwt` as defined in RFC 7523, and no client secret is sent. The key may be a PKCS#8 PEM or a private JWK, and it is held in the Inspector's secret store in the same way as a client secret.
2. Without a key, a configured client secret is used.
3. With neither, the client is public.

Every enterprise-managed token request is subject to two transport rules. The token endpoint must be `https`, except that a loopback host may use `http`, and any other request is refused. A redirect is followed only if it stays on the token endpoint's own origin.

DPoP, the experimental per-server option for sender-constrained tokens that is off by default, covers only part of this flow. When it is on, the ID-JAG redemption is signed, and the token that results is presented with DPoP proofs. The two earlier stages, the IdP sign-in and the ID-JAG exchange, carry no signature.